A chess club's developer wants Claude to run a small script on a ratings page to collect a table. The browser profile he plans to use is still logged in to the club's membership site, where the account can edit records.

Script execution in the beta browser toolset of Claude's Python and TypeScript SDKs is the `javascript_exec` member. Whatever it runs has the page's own authority: the page's cookies, its storage, and its signed-in sessions. The browser profile must therefore not be signed in to any account whose data or actions you wouldn't hand to Claude. If he wouldn't give Claude the membership account, it can't be in the profile, and he should start from a fresh one.

`javascript_exec` is off by default and needs a `confirm` callable to enable. Leave it off unless egress rules limit the browser to the hosts the task needs.